**Code review: Python helpers for the Claude Enterprise Admin API**

The submitted Python helpers support a spend limit dashboard built on the Claude Enterprise Admin API (public beta, Enterprise plans with usage credits enabled).

```python
def dollars(value):
    return int(value) / 100

def check(limit):
    assert limit["period"] == "monthly"
    assert limit["scope"]["type"] in ("user", "seat_tier", "rbac_group", "organization")

def next_params(params, body):
    params["page"] = body["next_page"].strip("=")
    return params

def log_error(body):
    print(body["error"]["message"])
```

**`dollars`.** Money arrives as strings in minor units of the billing currency, so `"50000"` is 500.00 USD. `int()` crashes on `period_to_date_spend`, the credit accrued since the current period began, because it can be fractional, like `"41280.125"`. Float division is also risky for large values. Use `Decimal(value) / 100`.

**`check`.** Both assertions should go. `period`, the recurring window in which a limit is enforced and spend resets, is `"monthly"` today but is an open string. `scope.type`, the level at which a limit is written, currently has the four types listed, and it is open too. Unknown values of either should be treated as opaque and fall through instead of failing.

**`next_params`.** The cursor is opaque, so it must never be edited, parsed or built. Send `next_page` back unchanged as `page`, and stop when it is null; this version crashes on null. Also keep `user_ids[]`, `status[]` and `actor_ids[]` fixed during a sequence. Changing one while reusing a cursor returns a 400, "cursor does not match current query parameters", and the caller has to restart from the first page.

**`log_error`.** Error bodies look like `{"type": "error", "error": {"type": "<error_type>", "message": "..."}, "request_id": "req_..."}`. Log `body["request_id"]` as well. It is always present, and it is what support needs quoted.